# When a `claude plugin eval` run ends on an API error

Claude Code's `claude plugin eval` command (v2.1.269 or later) runs a plugin against test cases and scores each run with graders, which are pass/fail checks on what Claude produced. Because every run is a real model call, a run can be cut off by the API itself. The command reports this on stderr with the warning "ended on an API error and scored 0 without grading".

The warning appears when the API responded to the final request of one or more runs with an HTTP error. A rate limit and a plan usage limit are two examples. An affected run receives a score of 0 and carries no grader results. The command then exits non-zero, and neither good scores elsewhere nor a low `--threshold` changes that.

## Baseline runs are counted

By default a case runs in two arms: with the plugin, and without it as a no-plugin baseline. The number in the warning covers runs from both arms. A baseline score never determines whether a case passes, which produces a result that looks contradictory at first: all cases pass, yet the command fails because a baseline run hit an API error.

The summary shows where the comparison was lost. In a two-arm run, the affected case prints `—` in place of its `W/OUT` value (the baseline column) and its `Δ` value (the comparison of plugin runs against the baseline).

## Version difference

Claude Code versions before v2.1.299 handled these runs differently. They graded a run that ended on an API error using whatever it had produced, instead of assigning 0 without grading.